# Reading a Claude Tag Bundle Domain object, field by field

List Bundle Domains, a beta organization endpoint of the Claude API, returns entries called Bundle Domains that describe the hosts a Claude Tag Bundle allows or blocks. This is the entry from the endpoint's example 200 response:

```json
{
  "id": "apr_01SvpyRQK3nN6eH9uhRA7n1q",
  "action": {
    "type": "allow"
  },
  "bundle_id": "capp_011CZkZjLP1cWxj5EtMmdgbq",
  "created_at": "2026-12-01T17:00:00Z",
  "match": {
    "condition": null,
    "hosts": ["example.com"],
    "methods": ["GET", "HEAD", "OPTIONS"],
    "path_patterns": ["^/docs(/|$)"],
    "ports": [443]
  },
  "read_only": false,
  "type": "bundle_domain",
  "updated_at": "2026-12-01T17:00:00Z"
}
```

**Which fields sit at the top level?** There are eight in this example: `id`, `action`, `bundle_id`, `created_at`, `match`, `read_only`, `type` and `updated_at`. The `type` value is `"bundle_domain"`.

**Where is the allow decision?** It is nested. `action` is an object rather than a string, and the word `allow` is the value of its own `type` field. That inner `action.type` is separate from the top-level `type`.

**What does `match` contain?** It groups five fields: `condition`, `hosts`, `methods`, `path_patterns` and `ports`. The last four are arrays in this example, even where they hold a single item.

**What does this entry say?** Its action is `allow`, and it matches the host `example.com` on port 443, for the methods `GET`, `HEAD` and `OPTIONS`, with the path pattern `^/docs(/|$)`. Its `condition` is null and `read_only` is false.